**`withoutHeader` and the gateway middleware in PHP SDK v1**

`withoutHeader` is the call to leave out of the middleware when a PHP application sends a gateway token alongside a Claude API key. In v1 of the Anthropic PHP SDK, the client holds one credential, so give it the token and let the middleware add the key as the `X-Api-Key` header. The gateway must remove its `Authorization` header before forwarding, since the Claude API expects one credential for each request.

```php
$client = new Client(authToken: $token);
```